**`label`, `description` and `preview` on `AskUserQuestion` options**

Each entry in the `options` list of an `AskUserQuestion` question, Claude Code's built-in tool for clarifying questions, has up to three keys as seen from the Python Agent SDK. `label` is the display text and runs 1 to 5 words. `description` explains what choosing the option means. `preview` is optional, and its content is rendered when that option has focus.

```python
{
    "label": str,           # 1-5 words
    "description": str,     # what the option means
    "preview": str | None,  # rendered when the option is focused
}
```